**Our test suite only checks status codes, and everything is green on Claude Fable 5.2. So nothing broke in the move from Claude Fable 5.1, correct?**

Not necessarily. The November 9, 2026 launch of Claude Fable 5.2 and Claude Mythos 5.2 listed four changes from Claude Fable 5.1 that could break code, and a status check catches only three of them. A failed prefix check with `prefix_mismatch_behavior` unset, `computer_20251124` outside Amazon Bedrock, and an unsupported advisor for the advisor tool each returned a 400 error.

The fourth change was silent. No other model read the thinking blocks that these two models produced, so the API dropped those blocks when a conversation switched to another model, and it reported no error. Review any code path that changes models partway through a conversation.